An audiobook publisher runs an agent that reads long manuscripts and marks which character speaks each line. The developer pastes a homemade "roughly 60% full" note into every turn so the agent can pace itself, and wonders whether any Claude model keeps that tally unaided.

Two do. Claude Haiku 4.5 and Claude Sonnet 4.5 have context awareness, and no other Claude model has it. They follow how much of the context window, their "token budget," remains as a conversation goes on, and they manage tasks against that space. Claude Sonnet 4.5 is retired on Anthropic-operated platforms, so Claude Haiku 4.5 is the one to use there.

Claude might sometimes wind its work down near the context limit. If the publisher's harness compacts context or saves it to external files, the prompt should say so.